Send destinations in Common Room fall into two kinds, according to the Common Room plugin's manager-report skill. Names of the form `addTo…Sequence` are sequences, while `exportTo…` and `create…Prospect` destinations create CRM records. The skill notes that a workflow often sends one contact to several destinations, for example an Outreach sequence plus a Salesforce export. It has Claude fetch the destination names in use once, with this query:

```
actions by ["sepDestination"] with repMetrics: ["recordsAddedToSep"]
```